Setting `DISABLE_TELEMETRY` to `1` stops Claude Code from sending its operational telemetry. The variable is relevant to Claude Enterprise organizations that use customer-managed encryption keys (CMEK) and connect Claude Code through an LLM gateway or proxy, meaning a custom `ANTHROPIC_BASE_URL`. In that configuration CMEK doesn't apply to the telemetry, so the organization's key doesn't protect it.

```bash
export DISABLE_TELEMETRY=1
```